`new Anthropic({ logLevel: "debug" })` creates an Anthropic TypeScript SDK client that logs HTTP requests and responses, headers and most bodies included.

```typescript
const client = new Anthropic({
  logLevel: "debug"
});
```

Redaction is partial. Some authentication-related headers, for example `authorization` and `x-api-key`, are redacted, yet sensitive data in request and response bodies might remain visible. All of the SDK's log messages are intended for debugging only, and a new release may change their format and content.